# Code review: a Claude Code shell setup for an LLM gateway

A developer's Claude Code auto mode sessions show `Disabled` in the **Auto mode server** row of `/status` from the moment they start. That value means Claude Code is sending requests without auto mode's server-side checks. Here is the shell setup under review:

```bash
export ANTHROPIC_BASE_URL=https://gateway.example.com
export CLAUDE_CODE_AUTO_MODE_SERVER=0
export CLAUDE_CODE_DISABLE_EXPERIMENTAL_BETAS=1
export CLAUDE_CODE_ENABLE_GATEWAY_MODEL_DISCOVERY=1
```

**Line 2.** For the session being tested, delete `CLAUDE_CODE_AUTO_MODE_SERVER=0`, and remove it from any settings files as well.

**Line 3.** The answer depends on the gateway. If it accepts beta features, drop this variable too. If this `ANTHROPIC_BASE_URL` gateway needs it, leave it in and turn the checks on explicitly, in the shell or in user settings:

```bash
export CLAUDE_CODE_DISABLE_EXPERIMENTAL_BETAS=1
export CLAUDE_CODE_AUTO_MODE_SERVER=1
```

Where managed settings are what set `CLAUDE_CODE_DISABLE_EXPERIMENTAL_BETAS`, put `CLAUDE_CODE_AUTO_MODE_SERVER=1` in managed settings also.

**Line 4.** This line concerns model discovery rather than the checks. It lets Claude Code ask the gateway for its model list, and it can be set in a developer's environment, as here, or through managed settings. Discovery starts out off for a reason: a gateway backed by one shared API key would otherwise show every user each model that key can access. Confirm that exposure is intended.

**Before approving.** Restart Claude Code after every edit and read the `/status` row again. The changes should land before February 16, 2027, because Claude Code's own classifier requests end on that date.